# Worked example: a Claude Code plugin policy with two marketplaces

A marketplace is a catalog that Claude Code installs plugins from. Most organizations permit two of them, Anthropic's official one (`anthropics/claude-plugins-official` on GitHub) and their own, and register both so that every machine has them. An administrator does this in managed settings, the policy file or server-delivered policy that each machine in the organization reads:

```json
{
  "strictKnownMarketplaces": [
    { "source": "github", "repo": "anthropics/claude-plugins-official" },
    { "source": "github", "repo": "your-org/*" },
    { "source": "skills-dir" }
  ],
  "extraKnownMarketplaces": {
    "claude-plugins-official": {
      "source": { "source": "github", "repo": "anthropics/claude-plugins-official" }
    },
    "your-marketplace": {
      "source": { "source": "github", "repo": "your-org/your-marketplace" },
      "autoUpdate": true
    }
  },
  "enabledPlugins": {
    "code-formatter@your-marketplace": true,
    "deploy-helper@your-marketplace": true
  },
  "disableSideloadFlags": true
}
```

Each key has one job. `strictKnownMarketplaces` is the allowlist, and its `your-org/*` owner wildcard requires Claude Code v2.1.223 or later. `extraKnownMarketplaces` registers the two marketplaces. `enabledPlugins` force-enables `code-formatter` and `deploy-helper`. `disableSideloadFlags` rejects `--plugin-dir`.

Two commands show the policy at work on a managed machine. Running `/plugin marketplace add https://example.com/other-marketplace.git` fails, because that source is outside the allowlist; the message contains `is blocked by enterprise policy` and then the allowed sources. Running `claude --plugin-dir ./x` exits, and its message names `disableSideloadFlags`.

The third allowlist entry is easy to mistake for clutter, since `{ "source": "skills-dir" }` matches no marketplace. It keeps skills-directory plugins loading. These are folders under `~/.claude/skills/` or a project's `.claude/skills/` that carry a `.claude-plugin/plugin.json`. Deleting the entry stops them from loading, and locking any customization type with `strictPluginOnlyCustomization` stops them even when the entry is present.